**Lecture notes: checkpoints and overshoot in Managed Agents budget enforcement**

A budget on a Claude Managed Agents session (beta) works through checkpoints. Knowing where they sit explains how far spending can pass the cap.

**What is counted.** The platform keeps a total called list cost. It adds model tokens at each serving model's list price, $10 USD for every 1,000 web searches (one cent each), and $0.08 USD for every hour of session running time.

**The basic checkpoint.** The total is tested before each model request and never in the middle of one. When it has reached the cap, all threads pause ahead of their next requests.

**The consequence.** A request admitted just under the cap finishes and carries the total over it. A 50-cent session (`"50"`) that pauses at `"53"` is behaving as designed. The excess in model spend is bounded by one request per thread, but the tool calls in that last response still execute. If they run two web searches, that adds two cents plus the running time. The budget bounds new work, so a cap should be sized with this margin included.

**The second checkpoint.** Sessions with async tools are also tested before each tool call, and no new call runs once the cap is reached. Work that is already open keeps adding to list cost until it ends, and that includes a call you allow while at the cap. Such a session may go idle with `requires_action` before `budget_reached`. After you send a confirmation or tool result, it may show `running` again, without any model request, and then go idle with `budget_reached`.